A consultancy's developer would like to publish a Claude add-on straight from a working folder and skip the zip step. He passes the opened files directly to the Anthropic Python SDK, and the folder structure is lost.

A bare file object goes out under its base name only. The Plugins API (Claude Enterprise organizations only) reads each part's file name as its path within the plugin, so each file should be wrapped in a `(filename, file)` tuple that spells out the path:

```python
client = anthropic.Anthropic()

with (
    open(".claude-plugin/plugin.json", "rb") as manifest,
    open("skills/account-research/SKILL.md", "rb") as skill_md,
):
    plugin = client.organization.plugins.create(
        files=[
            (".claude-plugin/plugin.json", manifest),
            ("skills/account-research/SKILL.md", skill_md),
        ],
        marketplace_id="marketplace_01Lp8uM5qS1yG6tV3aW4kQ7r",
    )
```

The first item of each tuple is the path that gets sent. The optional `marketplace_id` directs the plugin to a chosen organization-owned `manual` marketplace.